**Q: My privacy-legal profile is sitting in the old plugin cache folder. Do I have to redo the whole setup to get it into the config location?**

Not if the file is complete and the config path is empty. The `cold-start-interview` skill of the privacy-legal plugin, in Anthropic's claude-for-legal repository, has a migration step. It looks for a populated CLAUDE.md, meaning one with no `[PLACEHOLDER]` markers, at the old cache path:

```
~/.claude/plugins/cache/claude-for-legal/privacy-legal/*/CLAUDE.md
```

When such a file exists there but not at the config path, `~/.claude/plugins/config/claude-for-legal/privacy-legal/CLAUDE.md`, the skill tells Claude to copy it to the config path and show you what was migrated.